Knowing when and how to apply AI to a creative project, and when to step back instead of delegating, relies on two competencies working together: Delegation and Diligence. Claude Academy's "AI Fluency for creative work" covers this pairing alongside the common pitfalls that AI use brings to creative practice, and refers to it as the outer loop.